A user with no contract written yet can describe one in plain language and have it drafted through the RIA Sign plugin for Claude, while a user who already holds the contract text can send that text instead. For contracts that get reused, RIA Sign saves templates whose placeholders are left for each signer to complete when signing.